**The workspace field that never holds a value**

Among the six settings that the Claude Tag API (beta, Claude Enterprise only) returns for a Slack workspace, one is `null` on every read. Trying to fill it with a value such as `{"type": "automatic"}` produces a `400`, whereas passing `null` is accepted and changes nothing. The field describes how Claude participates in an individual channel, so it has to be written per channel. It is `reply_mode`.